Wanting to understand why an assistant followed an odd coding convention, team lead Farah fetches the session transcript and searches it for the system prompt, the tool definitions and the model's reasoning. She finds none of them.

Transcripts from the Claude Compliance API endpoint `GET /v1/compliance/apps/sessions/local/{local_session_id}/messages` leave those three things out. Extended-thinking content is never included. The request's `tools[]` definitions never appear as transcript messages. The request's `system` field is never included either, though a presence-only marker message is emitted when it was set, which shows that a system prompt existed without revealing its text.

Project-level instructions, such as CLAUDE.md files, are included. They appear in the message stream as a user-role context block, so Farah should look among the user-role messages for any project instruction that explains the convention.